**Q: I want to try Claude Code through our new LLM gateway before rolling it out. I should put the URL and key in my settings file, right?**

No. Type the values directly into a terminal, not into a settings file or `.env`. They then last only for that terminal session, and closing it puts your machine back on its normal configuration. Use the same configuration that the rollout will deliver to everyone, and test before distributing anything.

Bash or Zsh:

```bash
export ANTHROPIC_BASE_URL=https://llm-gateway.example.com
export ANTHROPIC_AUTH_TOKEN="<developer-key>"
```

PowerShell:

```powershell
$env:ANTHROPIC_BASE_URL = "https://llm-gateway.example.com"
$env:ANTHROPIC_AUTH_TOKEN = "<developer-key>"
```

`<developer-key>` is a key issued by the gateway. If your gateway reads keys from the `x-api-key` header, set `ANTHROPIC_API_KEY` in place of `ANTHROPIC_AUTH_TOKEN`.